A robotics company on Claude Enterprise wants a viewer in which reviewers read what was said in past Claude Code and Cowork sessions. A developer has started piecing conversations together from prompt and response events that arrive at the company's telemetry collector.

That route is possible, since OpenTelemetry logging, which streams per-event data to a collector the customer runs, can also capture prompts and responses. For retrieving the content of Cowork and Claude Code sessions, however, Anthropic recommends the Claude Compliance API. It returns retained per-session transcripts from Anthropic on request, so the viewer gets content organized by session.

The developer lists sessions and fetches transcripts with a Compliance Access Key carrying the relevant scope, passed in `x-api-key` along with an `anthropic-version` header such as `2026-10-21`. The collector remains useful for token, cost, and host metadata as activity occurs.